Nothing has to be configured to get multiple tool calls per response from the Claude Messages API, because that behavior is the default. Only opting out requires a setting. A request to `claude-opus-5-6` about the weather in San Francisco and New York may produce two `get_weather` calls at once unless the developer switches parallelism off. The switch is nested rather than top-level: put `disable_parallel_tool_use: true` inside `tool_choice`.